Scoping comes first when building an eval for a Claude-powered app. It means picking the single use-case or feature that most needs a measured number and setting the others aside for now. That chosen feature is the eval's flow, and each eval covers exactly one flow. Trying to build a grand unified benchmark that scores the whole application at once is the approach to avoid.